Elapsed time and newer connections decide how to recover when an unlink through the Claude API fails partway with a `503`. Inside a day of the first request, calling the unlink endpoint again with backoff finishes the job, at the price of ending any connection that the customer has made in the meantime. To keep such a connection, or once the day is over, Linked billing (Claude Platform OAuth, beta) offers revocation requests to `auth.claude.com`, one per `connection_id` stored before the failure.